After a reorganization, Grace inherits a long list of sign-in rules in Claude for Government, and she can't tell which ones still do anything. She has started keeping a spreadsheet of guesses.

The console already tells her. Sign-in rules place people in an organization each time they sign in, and each one shows a status line with diagnostics:

- **Last matched** shows when the rule most recently matched someone, and **Never matched** appears if it hasn't.
- A **target deactivated** badge means the rule points at an organization that has been deactivated.
- A **stale value** badge means the condition refers to something that no longer exists, such as a domain removed from the verified list.

A rule with either badge is skipped during evaluation, so it places nobody. If new staff depended on such a rule, Grace needs a working rule that covers them.